**Whether to restart servers after stopping a compromised sandbox**

Restarting a self-hosted Claude Managed Agents server erases it if it has no database, so check for one before restarting. The reason to consider a restart anyway is that connections may linger: until the servers restart, an event stream opened with a leaked key or worker token can remain open. A stream opened with a single sign-on token has its own limit, closing a minute after that token's expiry.